**Sessions and settings that remain after the Claude Code VS Code extension is removed**

Removing the Claude Code extension from VS Code does not clear your sessions or your Claude Code settings. The sessions remain in `~/.claude/projects` and the settings remain in `~/.claude/settings.json`, and the Claude Code CLI reads both of them too. To drop a setting, edit `settings.json` and delete its key. To erase the sessions and related local data of a single project, use the standalone CLI, which is required for this, and run `claude purge`.